Once Claude is live in Slack, a single admin page covers the ongoing controls. It carries the organization's enable switch and the `Who can tag Claude` row. Clicking `Edit` on its `Direct messages` row reveals `Allow direct messages`. Organizations that started on a promotion also see an included-usage meter. Lower down, the `Channels` tab of `Claude’s access` gives Slack, each workspace, and each channel a page. Team and Enterprise organizations find all this on the Claude Tag page, in claude.ai under Organization settings › Products › Claude Tag.